Kenji tracks software spending at a 60-person agency. The engineering lead wants an agent that pushes fixes to every open GitHub pull request, and Kenji asks two questions before agreeing: where the charges land, and what stops them from growing in a busy month.

The agent, PR Steward, is in public beta on Claude's Team and Enterprise plans. Its usage is billed by tokens to the organization's usage credits, so the charges go to the agency and not against individual developers' own usage.

The second answer needs action. PR Steward has no spend limit of its own until someone sets one, and setting one takes an Owner role. That requirement is narrower than the one for enabling the agent, which an Owner or a holder of the Claude Ship Admin permission can do. Kenji should ask an Owner of the Claude organization to set the limit.